**Q: For literature reviews, is ToolUniverse in Claude basically just a PubMed search box?**

It covers more than that. Using the ToolUniverse extension in the Claude Desktop App, Claude can search several databases (PubMed, Europe PMC and bioRxiv), summarize papers and extract key findings. It can also analyze citation networks with Semantic Scholar, identify trends through temporal analysis and cross-reference results with clinical trial data from ClinicalTrials.gov. You can ask for structured output with citations, as in this sample prompt:

```
Search PubMed and Europe PMC for recent CRISPR off-target detection methods, extract key experimental settings and reported failure modes, and produce a structured comparison table with citations.
```